**What am I vouching for about where my code came from when I contribute to Anthropic's Terraform provider?**

Two things, set out in section 5 of the Anthropic Terraform project's Individual Contributor License Agreement (CLA) v2.2. First, you represent that each of your contributions is your original creation; submissions made on behalf of others are handled in section 7 instead. Second, you represent that your submissions include complete details of any third-party license or other restriction associated with any part of your contributions, such as related patents and trademarks. That second representation covers the licenses and restrictions of which you are personally aware.